**The hooks module and a mod's missing command**

The hooks module is the JavaScript or TypeScript entry file of a Claude Code mod, such as `hooks/register.js`, and its code registers the mod's slash commands. In the example mod `first-mod`, that code adds `/tally`. The command list therefore shows whether the module loaded: when `/tally` is absent from it, the hooks module did not load. Mods need Claude Code v2.1.287 or later.